The prompt came back without complaint after a developer at a textbook-resale marketplace recreated his agent server, but he isn't sure it really came up. He had just added email settings to self-hosted Claude Managed Agents on Docker Compose and run `docker compose up -d --force-recreate cma-server`.

The status of the `cma-server` service answers the question:

```bash
docker compose ps cma-server
```

The output should show `healthy`. If it doesn't, he reads the logs of both the `migrate` and `cma-server` services:

```bash
docker compose logs migrate cma-server
```

Several email mistakes keep the server from starting, and they are worth reviewing alongside the logs: two `console` sections in the settings file, `mail.port` set to `465`, or a `mail` section missing one of the required `host`, `from` and `recipients` settings.